**Workspace ownership in Claude Tag**

Ownership in Claude Tag comes from a connection that an organization owner makes in claude.ai between a Slack workspace and the organization. For as long as the connection is active, the organization owns that workspace and its channels. The Claude Tag API, which is in beta and limited to Claude Enterprise organizations, answers a request for a channel or workspace that you don't own with `404`, exactly as it would for one that doesn't exist.